A homemade cost calculator for a map-tile rendering service's coding agent disagrees badly with Anthropic's published per-task costs for Claude models on SWE-bench Pro, a software-engineering benchmark. The developer's script treats all input tokens alike, while Anthropic's figures assume prompt caching.

Anthropic priced these runs as a customer's organization is metered. For each request, the prior prompt counts as a cache read, and the new tokens count as a 5-minute cache write. The token counts came from the runs' own usage records, and the result was checked against a customer ledger. Claude Fable 5.2 is an exception: the same metering was applied to each attempt's token totals, so its costs are estimates.

To get comparable numbers, the developer turns on prompt caching and splits every request's input into those two categories. Each is priced at the rate for the model in use, since cache-read prices differ by model.